An online school runs a homework helper and a nightly lesson-tagging job against the same Claude model on Azure. The developers want to manage the two workloads separately instead of pacing them by hand.

Custom deployments in Claude in Microsoft Foundry do this. A deployment is the model instance that API calls reach. Its name equals the model ID by default, but the Foundry portal allows differently named deployments for separate configurations, versions, or rate limits. Requests carry the deployment name in `model`, as in this Python SDK call:

```python
import os
from anthropic import AnthropicFoundry

client = AnthropicFoundry(
    api_key=os.environ.get("ANTHROPIC_FOUNDRY_API_KEY"),
    resource="example-resource",
)

message = client.messages.create(
    model="homework-helper",
    max_tokens=1024,
    messages=[{"role": "user", "content": "Explain fractions."}],
)
```

Here `homework-helper` is a name the school picked, which cannot be changed after creation. The tagging job passes its own deployment's name.